**Logging middleware crashes on 401s and Admin API calls**

*Our wrapper stores the workspace ID from every Claude API response. It works for normal traffic but throws on 401 errors and on our admin scripts. Is something misconfigured?*

Nothing is misconfigured; your wrapper has to treat the header as optional. `anthropic-workspace-id` reports the workspace that the request's API key or access token resolved to, and it is left off in two situations:

- The credential doesn't resolve to a workspace. Admin API requests, which operate at the organization level, are an example.
- The request fails before authentication completes, such as with a 401 error.

Both of your failures fall under these cases. Don't interpret a missing header as "this ran in the default workspace", because default-workspace requests do carry the header, with that workspace's `wrkspc_` ID.